An e-book subscription service first tested Claude-written chapter teasers with a credential from the Claude Console. Now its operations lead asks whether the feature can instead run through the cloud provider that already hosts the rest of the service, and whether the same login carries over.

Claude is available along two paths: the first-party Claude API at `https://api.anthropic.com`, and cloud platforms on AWS, Google Cloud or Microsoft Azure. Four considerations guide the choice: infrastructure, feature availability, compliance requirements and pricing preferences. For this team, infrastructure points toward the cloud platform, but feature availability varies by platform, so the developer should confirm that the features the teasers rely on are offered there.

The login changes with the path. On a cloud platform, requests authenticate with that platform's own credentials, so the teaser service needs to be set up with those.